A caterer staring at a blank email to an event venue can't decide on a first line. The Slop Test, a reference file Claude follows in the outreach-composer skill of Anthropic's small-business plugin, bans eight openers because they read as generated regardless of what follows:

- "I hope this email finds you well"
- "I hope you're doing well"
- "I wanted to reach out"
- "I came across your company and"
- "I've been following your work"
- "Quick question for you"
- "I'll keep this brief"
- "I know you're busy, so"

The file says to open with the specific reason for writing: the permit filing, the mutual customer, the thing that happened. Its own example of a good opener is:

```
Good: Saw you filed for the Kellogg Street building. Congratulations.
```